**A colleague told me we need "prompt evaluation" for our Claude feature. I assumed that's just another name for prompt engineering, meaning polishing the wording. Am I wrong?**

They are different activities. Prompt engineering is about how to write a prompt for Claude, with techniques such as multishot prompting and structuring with XML tags. Prompt evaluation does not focus on the writing at all. It measures how effective a prompt is, and it does so through automated testing.

So your colleague is asking for measurement. You would take the prompt you have already drafted and run automated tests on it, for example checking Claude's outputs against expected answers or comparing two versions of the same prompt.